**A Claude Code disk error that names no directory**

If Claude Code says a command didn't start because the disk is full but gives no path, there are two places to check: the volume that holds the system temp directory, for example `/tmp`, and the directory configured in `CLAUDE_CODE_TMPDIR`. The pathless message was used before v2.1.309. It read `The command was not started: this computer's disk is full (ENOSPC), so the file that captures command output could not be created. Nothing ran.`, and a variant carried `(EDQUOT)` as the code.